A usage tracker for a Claude Messages API stream should replace its stored token count with the newer figure instead of adding to it. The reason is that the counts are cumulative, meaning a later value already includes what an earlier one reported. This applies to the token counts in the `usage` field of the `message_delta` event.